**How secrets reach the vault in the road trip planner**

The heredocs in `agents/setup.sh` are the only path by which secrets reach the vault in the road trip planner quickstart (anthropics/claude-quickstarts). Its `CLAUDE.md` forbids writing a vendor key into a YAML or agent file, because `ant apply` sends those files whole. Passing a key as a CLI flag is forbidden as well.